**MCPB and remote connector: how each one runs**

An MCPB (MCP Bundle, `.mcpb`) is a packaged local MCP server for Claude Desktop. It runs on the user's machine, uses stdio as its transport, and has access to local and internal resources. A remote connector differs on each point: it runs on the developer's servers, uses HTTPS, and is accessed through Anthropic's infrastructure.

| | MCPB | Remote connector |
| - | - | - |
| Runs on | User's machine | Developer's servers |
| Transport | stdio | HTTPS |